# How to Find Organization Values When Customizing a Plugin

The search-strategies reference of the cowork-plugin-customizer skill, in Anthropic's knowledge-work-plugins repository, separates two jobs. One is identifying tool names, which it sorts into source control, project management, chat, analytics, design and CRM. The other is finding organization values, which it sorts into workspace/project IDs, team conventions, and channel/team names. These steps cover the second job and assume that knowledge MCPs, the connections Claude searches for organizational context, are configured.

1. **Locate workspace and project IDs.** Search for existing integrations or bookmarked links, then look for admin or setup documentation. This is the only one of the three categories for which the reference gives no quoted keywords.

2. **Learn the team's conventions.** Run one search for "story points" OR "estimation" and another for "workflow" OR "ticket status". Engineering process docs are the material to look for.

3. **Collect channel and team names.** Search "standup" OR "engineering" OR "releases", and watch the results for channel naming patterns.

The three categories differ in how many keyword queries they carry. Team conventions have two, channel and team names have one, and IDs have a description of where to search instead. They also differ in what counts as evidence. IDs and conventions both lead toward documentation, admin or setup documentation in the first case and engineering process docs in the second. Channel and team names are found by noticing how channels are named.